Three months after adding Claude Code to the pipeline, Marcus has to tell his CTO whether it is paying off. He started drafting a developer survey and a custom dashboard, then wondered whether the data already existed somewhere.

It does. The AI-native SDLC playbook measures Claude Code CI/CD integration with two indicators, both drawn from systems the team already runs.

The leading indicator is the share of pipeline failures that get triaged without paging a human. Marcus can take it from the CI/CD pipeline logs.

The lagging indicator is the set of DevOps Research and Assessment (DORA) measures, which the CI system and deployment tooling already emit.

Marcus drops the survey, pulls the triage share from the logs and reports it next to the DORA measures.